**No JWT from an identity provider: which fields do I send?**

*Sign in with Claude code I've seen sends `client_assertion`. One of my apps is a public client and another has a client secret. What changes?*

A client assertion is a short-lived JWT from your identity provider, sent to `auth.claude.com` through two fields, `client_assertion_type` and `client_assertion`. In the Sign in with Claude beta, your two apps each handle those fields differently:

- **Public client:** it has no client assertion. Omit both `client_assertion_type` and `client_assertion`, and drop any function that reads the assertion file.
- **App with a client secret:** send `client_secret` in place of the two assertion fields.

So neither of your apps sends `client_assertion`; only an app that authenticates with such a JWT does.